**Q: I like tidy naming, so I planned to call my deployment role `anthropic-efs-deployer`. Any problem with the Enterprise Frontier Safeguards storage bucket?**

Yes, pick another name. The bucket policy that the setup file creates for customer-owned storage in Enterprise Frontier Safeguards (EFS, in beta) refuses every IAM role whose name starts with `anthropic-efs-`, apart from the roles belonging to that setup. Leave `anthropic-efs-` out of the names and paths of all your own roles, including the one that deploys the file.

The policy does three other things on the Amazon S3 bucket. It denies permanent deletes of object versions under `slab/`, it refuses requests that don't use TLS, and it lets Amazon S3 deliver the inventory reports.